**We're upgrading from `claude-sonnet-5` to `claude-sonnet-5-6`. Does that move our MCP tunnel out of preview?**
*I figured newer models get the finished version of features.*

The upgrade leaves the status where it was. MCP tunnels on Claude Platform, the feature that lets Claude call private Model Context Protocol (MCP) servers, are a research preview on every model, so `claude-sonnet-5` and `claude-sonnet-5-6` share the same maturity. This holds on both the Messages API and Claude Managed Agents. Whichever model you choose, tunnels are provided as-is with no uptime, support, or continuity commitment, they rely on Cloudflare, which makes no availability commitment for the transport, and Anthropic may modify or discontinue them at any time.